# Five Ways to Spend Less Zoom API Quota

The Zoom plugin, a partner-built Claude plugin in Anthropic's knowledge-work-plugins repository, includes a REST API rate-limits reference. It names five best practices for staying within Zoom's limits: cache GET responses, use webhooks instead of polling, batch operations, use QSS for quality data, and distribute requests over time. The first four reduce the number of calls, and the fifth changes when the remaining calls are made.

**Caching.** A GET response can be kept and reused. The reference's `cachedGet` function stores each URL's data and a timestamp in a `Map` and serves the stored copy while it is younger than `CACHE_TTL`, which is set to 60000 ms (1 minute).

**Webhooks.** Polling means asking the API for changes on a timer, such as fetching meetings every minute, and it uses API quota. The recommended alternative is to receive webhook events: a `POST /webhook` handler acts on `meeting.started` and returns status 200.

**Batching.** List endpoints with pagination replace individual fetches. Calling `getUser` once per user costs N API calls, while `listUsers({ page_size: 300 })` is 1 API call.

**QSS.** For Quality of Service data, the push-based QSS is preferred to polling. It streams telemetry via webhooks/WebSocket, pushes data 4-6 times per minute, and reduces the need to poll the Reports API.

**Spreading requests out.** Firing everything at once may hit the rate limit, so a loop with a 100 ms pause is recommended:

```javascript
// DON'T: Burst all requests at once
await Promise.all(users.map(u => updateUser(u)));  // May hit rate limit

// DO: Distribute over time
for (const user of users) {
  await updateUser(user);
  await sleep(100);  // 100ms between requests
}
```